**Can I reuse my Safety Cases polling parameters for Safety Notices?**

*My cases poller sends `updated_at[gte]` and `order_by`. Same for notices?*

Not quite. Safety Notices, the messages Anthropic sends about your cases or organization, never change, and they have neither `updated_at` nor `order_by`. In the Safety Cases API (beta, part of the Compliance API), poll this endpoint:

```
GET /v1/compliance/review/notices
```

Send `created_at[gte]` together with `order=asc`, and save the largest `created_at` you have read as your checkpoint. Results can repeat, so match each Safety Notice by its `id` to avoid handling it twice. Paging works as it does for cases: pass `next_page` as `page` until it returns `null`.